**Will a tools update open a new site for my researcher agent?**

*My multiagent Claude Managed Agents session is idle. I plan to add `arxiv.org` to `allowed_domains` with a session tools update so the researcher on the roster can fetch from it. Enough?*

That depends on the researcher's own list. A tools update on an idle multiagent session changes only the coordinator's `web_search` and `web_fetch` domain lists, and those bind every thread from its next turn. A roster agent's own lists keep the values they had at session create.

Allow-lists intersect, so if the researcher has its own `allowed_domains` without `arxiv.org`, the site remains unreachable for it in this session. If the coordinator's list was the only obstacle, the update takes effect on the researcher's next turn.